Remote Control in Claude Code makes the web and mobile interfaces a window into a session that runs on your own machine. It has two requirements: the computer stays on, and the `claude` process keeps running. Meeting only the first isn't sufficient. Quit the terminal app or stop the process, and the session goes offline, which is what you'll find on opening the Claude app later. Sleep is handled differently: if the laptop sleeps, Claude Code reconnects automatically once the machine comes back online.